"The run says success, but my 'history shrunk' log line never prints," a QA engineer named Rosa wrote in her bug report. Her test continued a Claude Agent SDK session and sent `/compact`, the command that summarizes older messages. That session contained a prompt, and Claude had not yet replied to it.

This is expected behavior. If a continued session has messages but none that `/compact` can summarize, the run finishes with a `success` result, not an error. The `compact_boundary` system message, which reports a completed compaction, never arrives. The explanation sits in the result text, which in Rosa's case reads `Not enough messages to compact.`

Her test should print that text too. In Python:

```python
if isinstance(message, ResultMessage) and message.subtype == "success":
    print(message.result)
```

To verify that compaction ran, she should assert on `compact_boundary` instead of on `success`.